A district science coordinator worries that a lesson-planning assistant will align every plan to one default framework, although her teachers answer to their own state's standards. One of them simply typed, "I teach in Virginia."

That sentence is enough for the `k12-lesson-plan-creation` skill in Anthropic's anthropics/k12-teacher-skills repository. Its science reference tells Claude to scan the conversation for any state signal: a state name, state-specific codes such as TEKS, SOL, OAS or CA-NGSS, or the phrase "I teach in [state]". When one is found, Claude stores the state name and passes it as the jurisdiction in the standard lookup in the Learning Commons Knowledge Graph, the connector that gives Claude access to academic standards across all 50 states. Claude also updates the default standard framework, which for science is otherwise NGSS, to match that state.